Slide nine of a meetup talk reads, "Run the agent's commands on your own box and the data rules change." The speaker, who built a birdsong-tagging app, wants to check that line before presenting it.

Her app uses self-hosted sandboxes in Claude Managed Agents, a beta feature (header `managed-agents-2026-04-01`) in which a worker process on her machine runs the agent's tool calls. Tool inputs and outputs still flow to Managed Agents on Anthropic's side so that the model can see results and decide what to do next.

The slide should state two statuses. Self-hosted sandboxes are not eligible for HIPAA. They are also not eligible for zero data retention (ZDR), with a single exception: self-hosted Managed Agents under Legacy ZDR. That exception concerns ZDR only, so the HIPAA line on the slide has no footnote.